An integration that lists, reads, adds, updates and deletes firmware update rules in Zoom Phone draws on five granular OAuth scopes, one for each action. They are written below in that order with the `:admin` suffix, and replacing it with `:master` gives the other listed variant. The Zoom plugin for Claude, a partner-built plugin in anthropics/knowledge-work-plugins, files them in its `oauth` skill under Firmware Update Rules.

```
phone:read:list_firmware_update_rules:admin
phone:read:firmware_update_rule:admin
phone:write:firmware_update_rule:admin
phone:update:firmware_update_rule:admin
phone:delete:firmware_update_rule:admin
```